A junior engineer, Dashiell, runs his first request for the company's Claude projects and gets exactly 20 back. He knows there are several hundred, and he wonders whether he can ask for 500 at once.

The number he saw is the default. On the Compliance API's List projects endpoint, `GET /v1/compliance/apps/projects`, the optional `limit` query parameter sets the maximum number of results. Its default is 20, its minimum is 1 and its maximum is 100, so 500 is outside the allowed range. The largest page he can request looks like this:

```bash
curl "https://api.anthropic.com/v1/compliance/apps/projects?limit=100" \
    -H 'anthropic-version: 2026-10-21' \
    -H "Authorization: Bearer $ANTHROPIC_COMPLIANCE_API_KEY"
```

`limit` is a ceiling, and a page may hold fewer projects. For the remaining projects he passes each response's `next_page` token as the `page` parameter.